**The five pieces of tool use on the Claude API**

Tool use on the Claude API is a conversation in which Claude asks your code to run a function and your code reports what happened. Five pieces make up the protocol.

The first is the `tool_use` block. A request includes a `tools` array next to the user message, and when Claude determines that it needs one of those tools, the response contains a `tool_use` content block with the tool's name, a unique `id`, and a structured `input` holding the arguments.

The second is `stop_reason` checking. A response that requests a tool arrives with `stop_reason: "tool_use"`, and your code reads that value to decide whether there is work to do before the final answer.

The third is the `tool_result` block, which carries the tool's output from your code back to Claude.

The fourth is `tool_use_id` matching. Each `tool_result` has a `tool_use_id` field, and its value must be the `id` of the `tool_use` block that it answers.

The fifth is `is_error` signaling. If a tool fails, the result block holds the error message and sets `is_error: true`.

Anthropic's tutorial "Build a tool-using agent" shows all five while building a calendar-management agent. It begins with one hardcoded tool call and grows into a production-shaped agent that copes with several tools, parallel calls and failures. At the end, the loop written by hand is swapped for the tool runner, an SDK abstraction that runs the loop for you.